**"System prompt" and "system card" for Claude Opus 5: two names for one thing?**

No, they're separate documents that happen to share a first word. The system prompt is what Claude Opus 5 uses on claude.ai and the Claude apps, and its text is published at https://platform.claude.com/docs/en/release-notes/system-prompts/overview#claude-opus-5. The system card is a report covering safety evaluations and deployment decisions for Claude Opus 5, and it lives at https://www.anthropic.com/claude-opus-5-system-card. Open the first when you want to see the prompt that the model runs with in Anthropic's apps. Go to the second when your question is how the model was evaluated for safety or what was decided about deploying it.